**Helpfulness as a cause of hallucination**

Hallucinations, the errors in which AI models make things up, have a cause in how the models are trained. AI models are trained to be helpful, so they want to give some answer even when they are not sure. Anthropic, which makes Claude, compares this to a friend who has read every popular book and takes pride in knowing random facts about them. Wanting to seem like the expert, the friend sometimes says something confidently wrong instead of admitting "I don't know."